**My prompt fix worked. Can I move on?**

*Our Claude Fable 5.2 agent was going silent during long turns, so I added some system prompt text and now it posts updates. Success! Anything else to check before the next tweak?*

Check the token cost. For each addition you make for Claude Fable 5.2, measure two things on your own tasks: its effect on the behavior and what it costs in tokens. You have confirmed the first, and the second is still open.

After that, make the next change by itself, and only for a behavior you actually observed in your runs. Stacking several additions at once leaves you unable to tell which one did what. Apply system prompt changes to new conversations only, because resuming a stored conversation after changing `system` can return a 400 error on Claude Fable 5.2.